**The lua-lsp README for Claude Code is pretty short, honestly. Where should I go if I want to read more about the Lua language server behind it?**

Two links appear under "More Information" in the README for lua-lsp, the plugin at `plugins/lua-lsp` in Anthropic's anthropics/claude-plugins-official repository. The first is the Lua Language Server GitHub repository at https://github.com/LuaLS/lua-language-server. The second is the documentation site at https://luals.github.io/. The plugin's own README covers only a one-line description, the supported `.lua` extension and installation steps, so these two addresses are where it sends readers who want more about the server.